A game studio's developers use Claude Code, and its tools engineer wants to catch unreleased title names in whatever a command returns. His filter examines the requests that announce Claude's actions, but never finds any output there.

The filter is looking at tool call frames from Inference hooks, the Claude Enterprise-only feature that sends signed requests to an organization's AI security server for an allow or deny verdict. A tool call frame holds each call's arguments and no result. Output reaches the server only when it is sent back to Claude in a later prompt frame, the request carrying the conversation transcript, normally inside a `tool_result` block.

In Claude Code and Cowork, a result that arrives while Claude works on something else can come in a `text` block of a `user` message, so he should scan both places. Coverage has limits: some results are replaced by a placeholder or left out.